Thesis, conviction and management access are human responsibilities in the split that Anthropic describes for an investment firm's front office. What moves to Claude is the routine side of the job, namely first drafts of notes, model updates and the reading of filings. Anthropic assigns the work this way for the seat called research and diligence in its guide "The AI investment firm".